**Key custody in Enterprise Frontier Safeguards: who can revoke, and who is affected**

Enterprise Frontier Safeguards (EFS) lets a platform's customer hold their own bucket, in either Amazon S3 or Google Cloud Storage. A customer-held key is a separate, optional part of that arrangement, and the bucket can be held with or without one.

*Revocation follows possession.* The party that holds a key is the party that can revoke it, and the revocation covers the traffic that uses that key. A customer with a key of their own can therefore revoke it for the traffic that uses it. This is one of the two reasons to choose customer-held storage: the customer needs to be able to revoke their key. The other reason concerns location, namely a customer who needs to keep safety data in their own cloud account.

*Failure follows dependence.* A platform's key or bucket may carry traffic for several customers. If it fails, every customer whose traffic uses it is affected. When the key or bucket belongs to one customer, a failure usually affects only that customer. The word "usually" matters, since the narrower impact is the typical outcome and not a guarantee.

*Confidentiality points the other way.* Customer custody has a cost for the platform, because the customer's team can read records in the bucket that show part of the platform's prompts and instructions. A platform that needs to keep its prompts from a customer should hold the bucket itself.